**I thought the two model settings in the advisor tool were independent. Can't I upgrade the main model to Claude Fable 5.2 now and leave the advisor for next quarter?**

They aren't independent once Claude Fable 5.2 is involved. With the advisor tool, the model you're calling the main model is the executor, and the advisor has its own `model` setting. A Claude Fable 5.2 executor needs that setting to be `claude-fable-5-2` or `claude-mythos-5-2`. This requirement is among the changes from Claude Fable 5.1 that can break your code, so update the advisor in the same release as the executor. Claude Mythos 5.2 is limited to organizations verified through Anthropic's verification programs, which leaves `claude-fable-5-2` for everyone else.